While testing edge cases, a QA analyst named Owen submits a prompt that pulls two ways: "custom meeting ui with the video sdk". He needs to know whether an error or a decision counts as a pass.

A decision passes. The routing reference for `zoom-general` in the partner-built Zoom plugin (anthropics/knowledge-work-plugins) expects that conflicting signals, meaning keyword matches that point to different skills, do not fail hard. The router produces warnings and preserves its guardrails, such as the rule that SDK embed and custom-video requests should not fall back to REST.

In the example router, Owen's prompt goes to `zoom-meeting-sdk-web-component-view`, and this check supplies one of its warnings:

```ts
if (s.meetingCustomUi && s.customVideo) {
  warnings.push('meeting UI intent and custom video intent both detected; prefer Meeting SDK Component View unless the user explicitly wants a non-meeting session');
}
```

Owen asserts a primary skill and a non-empty `warnings` list.